**Q: My project updates are scattered across email, Slack, meeting notes and a couple of project tools. Can Claude pull all of that together, or do I have to go one app at a time?**

You don't have to go app by app. In Claude.ai, once your tools are connected, Claude can query several data sources at once, including your emails, Slack channels, meeting notes and project tools. It extracts the relevant information even though each place stores it in a different format, then consolidates the results into a single tracker. That tracker shows three things in one view: who is working on what, which items are blocked, and where the project stands overall. You describe the project and the sources to search, and Claude assembles the status report from them.